"Runs on your computer" is the label that the Claude marketplace attaches to a connector for IONOS CLOUD infrastructure, meaning that the component executes locally on the user's machine. The connector's name is IONOS Cloud. It is included in the plugin IONOS Cloud MCP, whose stated purpose is to let users inspect and manage their IONOS CLOUD infrastructure through MCP.